Files in a music-licensing catalog have paths like `jazz/1962/take five.wav`, and a developer wants to use each path as the label on its bulk mood-tagging request so that answers can be traced back to tracks.

In the Message Batches API, that label is `custom_id`, the field that identifies each request in a Message Batch. It must be unique, run from 1 to 64 characters, and use only alphanumeric characters, hyphens and underscores. Slashes, spaces and dots break the rule, so raw paths do not qualify. An ID like `track_000187`, plus a lookup table to the path, does.

This Python check uses the exact pattern:

```python
import re

ids = ["track_000187", "track_000188"]
assert all(re.fullmatch(r"^[a-zA-Z0-9_-]{1,64}$", i) for i in ids)
assert len(ids) == len(set(ids))
```